Selectivity is the method a Claude Fable 5 brevity prompt prescribes for short output. The prompt says: "Being readable and being concise are different things, and readability matters more." Length comes down by choosing what to include and dropping details that would not change the reader's next step. Compression is excluded as a method, which covers fragments, abbreviations, jargon and arrow chains like A → B → fails.